**`ALLOWED_AGENT_IDS` in the Managed Agents TypeScript MCP server**

`ALLOWED_AGENT_IDS` is a comma-separated list of agent IDs read by the Claude Managed Agents TypeScript MCP server in anthropics/claude-quickstarts, and its README says to set it before you deploy. With the list set, `list_agents` returns only the listed agents, while `get_agent` and `create_session` refuse any other. Every tool that takes a `session_id` first confirms that the session belongs to a listed agent. The check is implemented in `src/scope.ts` alongside ID validation, and all tools pass through it.